**Q: Which input keys do I read for clicking, navigating and typing in the Claude browser use tool?**

For `browser_toolset_20260801`, `navigate` takes `url`, `type` takes `text`, and `left_click` takes `target`. The `target` comes in two forms, so a handler has to branch. One is an element reference obtained from `read_page` or `find`, identified by `target["type"] == "ref"` with the reference, such as `ref_3`, in `target["ref"]`. The other is a viewport coordinate in `target["x"]` and `target["y"]`. A Python stub:

```python
def click(target):
    if target["type"] == "ref":
        return f"clicked {target['ref']}"
    return f"clicked at ({target['x']}, {target['y']})"
```

Call it with `tool_input["target"]`, where `tool_input` is the `tool_use` block's `input`. References let a click happen without first locating the element in a screenshot.